**Running long tasks in Claude for Google Workspace**

Claude for Google Workspace, the beta sidebar in Google Docs, Sheets, and Slides, has two limits on running tasks. The sidebar has to remain open while Claude works, since closing it stops the current task. A single long operation can also run for up to six minutes before Google stops it. For a very large job, ask Claude to work in stages.